Claude Code's Manual permission mode, which prompts you before most edits, shell commands, and network access, has the config value `default`, yet you can also select it by a word that matches its name. Typing `claude --permission-mode manual` or writing the setting below picks the same mode:

```
"defaultMode": "manual"
```

Both work because the CLI treats `manual` as an alias for `default` anywhere you enter the value.